Dana maintains a credentials register for a streaming music company and fills it in by asking around: who made this key, when, and with what permissions? For Compliance Access Keys, the Compliance API can answer. The effective organization settings endpoint, `GET /v1/compliance/organizations/{org_uuid}/settings`, returns an `api_keys` array with entries like this:

```json
{
  "type": "compliance_api_key",
  "id": "apikey_01Hx7k2mP9nQ4rS6tU8vW0xY",
  "name": "Compliance Export Key",
  "scopes": ["read:compliance_activities", "read:compliance_org_data"],
  "is_active": true,
  "created_at": "2026-03-14T09:30:00Z",
  "created_by_id": "user_01Jz3a4bC5dE6fG7hI8jK9lM",
  "expires_at": null
}
```

`scopes` fills her permissions column, `created_at` and `expires_at` give the timestamps, and `is_active` shows whether the key is deactivated. `created_by_id` holds the creating user's ID, and her code must allow for `null` there. The secret value never appears in the response, so this endpoint can describe a key but cannot recover a lost one.